**How to check ERP record types during Claude for Manufacturing onboarding**

These steps follow `erp-scope.md`, a reference used by the `onboarding` skill of Anthropic's Claude for Manufacturing plugin.

1. **Leave the full metadata catalogue alone.** On a real account it runs past 100k characters and hundreds of custom record types.
2. **Check only the types that the plugin uses**, stating present or absent for each, plus its custom fields:

| Purpose | Record types |
|---|---|
| Part master, standard and average cost (every skill) | `item`, `assemblyitem` |
| Demand, late orders, shipments for containment | `salesorder`, `itemfulfillment` |
| Supplier history, heat and lot receipts | `purchaseorder`, `itemreceipt`, `vendor` |
| Lots on receipts and fulfilments | `inventorynumber` |
| Production work orders, closed-job actuals | `workorder` |
| Where stock sits, which locations are this plant | `location` |

3. **Keep failure distinct from absence.** Report a SuiteScript error as that error, attach the query that caused it, and mark the type **not checked**. It is never marked absent.
4. **Settle where work orders come from.** Record **ERP** when `workorder` is present and returns this plant's work orders. Record **MES only** when the ERP holds none, as at plants that run production in the MES (manufacturing execution system). The `data-consolidate` skill then takes work order identity from the MES export and reports *"work orders: MES only, per the plant profile"* in place of hundreds of mismatches.
5. **On Infor M3, test calls instead.** Run each call in the table of `shared/erp-connectors.md` once with a narrow filter and label it **answers**, **empty** or **fails**. The response "Record does not exist" means empty. A failed call is reported with its error and marked **not checked**. Work orders count as ERP when `PMS100MI_SearchMO` returns the facility's manufacturing orders, and as MES only otherwise.